A team running a warehouse-inventory agent swaps tools in and out of the request depending on the task, and wants to know which models will always refuse such requests once earlier thinking blocks are sent back.

The relevant rule is the preserved thinking check (history-editing check): a 400 saying a `thinking` block "is bound to a different conversation" when the system prompt, tool list, or an earlier message changed since the block was produced. It is enforced for every account on Claude Fable 5.2, Claude Mythos 5.2, Claude Opus 5.6 and Claude Sonnet 5.6. Claude Mythos 5.1 also enforces it for every account, on the Claude API, Vertex and Foundry. Before choosing any of these, the team should keep the tool list unchanged across a conversation whose thinking blocks it sends back, since a changed tool list is one of the three triggers.